The MCP server behind Claude's Microsoft 365 connector (MCP is the Model Context Protocol) neither stores nor manages user credentials for work or school accounts. Anthropic's backend infrastructure encrypts and manages those credentials instead. To reach the Microsoft Graph API, the interface through which Microsoft 365 data is accessed, the connector relies on Microsoft's Azure SDK, which performs the On-Behalf-Of token exchange and caches the tokens on a per-user basis.